Marisol runs finance operations at a logistics company on a Claude Enterprise plan. She has inherited a script that feeds a weekly chart of how many tokens the company used each day, and her director now wants the chart split by model.

The script calls Get Token Usage Over Time, `GET /v1/organizations/analytics/usage_report`, a legacy Claude Enterprise analytics endpoint that needs an API key with the `read:analytics` scope. It returns token usage across a date range in time buckets of a minute, an hour or a day. One or more `group_by[]` dimensions, such as product or model, break each bucket down further, so Marisol adds one parameter:

```
GET /v1/organizations/analytics/usage_report?starting_at=2026-03-02T00:00:00Z&ending_at=2026-03-09T00:00:00Z&bucket_width=1d&group_by[]=model
```

Had she been building from scratch, the right endpoint would be `GET /v1/organizations/analytics/usage` in the Usage and Cost Analytics API.